**Questions about Claude API thinking requests that stall, fail or stop**

**Why does the Python SDK raise `ValueError` before I get a response?**
It refuses a `max_tokens` value above 21,333 when the request isn't streamed. The TypeScript SDK does the same with `AnthropicError` and the Ruby SDK with `ArgumentError`. The Rust SDK gives an error, as does the Go SDK when `MaxTokens` passes that number. Streaming avoids the refusal.

**Is 21,333 an API limit?**
No, the Claude API has no rule like it. The CLI and the C#, Java and PHP SDKs never refuse for the models listed under Claude models. They raise nothing for a large value, and the request continues until its timeout.

**My request with heavy reasoning times out. What should I change?**
Thinking lengthens response time. When a request involves more than about 32,000 tokens of thinking, timeouts and connection limits become a risk, so send it through batch processing.

**Resumable Messages is on, and the partial thinking is missing. Can I send it back?**
You can't. An unfinished `thinking` block is excluded from `content` and has no signature. Only the token continues it.

**Claude wrote my stop sequence while reasoning. Why did the response keep going?**
The API matches `stop_sequences` only outside thinking. A sequence that shows up during thinking is not a match and doesn't end the response.